**We use Claude Platform on AWS. Can we run Managed Agents there, and does picking an older model get us out of beta in the Console builder?**

Claude Managed Agents is available on Claude Platform on AWS, in beta, which is the same status it has on the Claude API. Model choice doesn't change the builder's status either: the Claude Console agent builder, the visual interface for creating and testing agents, is in beta on every model. That holds whether you choose an earlier supported model such as `claude-opus-4-5-20251101` or a later one such as `claude-opus-5-6`. The required beta header for Managed Agents is `managed-agents-2026-04-01`.